**Going beyond two search methods in a RAG pipeline**

Two indexes, one for vector (semantic) search and one for BM25 (lexical) search, are the starting point for hybrid retrieval-augmented generation (RAG) in Claude Academy's course on Claude with Google Cloud's Vertex AI, but two is not a limit. A third index can join them, and the same merge step still applies. That step relies on where each text chunk ranks in each result list, and it functions no matter how many lists there are. The algorithm with this property is Reciprocal Rank Fusion (RRF).